Halfway through comparing project-management tools for a design studio, an agent on `claude-sonnet-5` needs an overview of what is open. The developer started drafting a formatter to print a numbered list of windows.

No formatter is required. The browser use tool (`browser_toolset_20260801`) has a `list_tabs` member, which takes no input. The executor answers with a single `browser_state` block containing the tab inventory, and the API turns it into text for Claude:

```text
Available tabs:
  • tab_id tab-1: "Documentation" (https://example.com/docs) (current)
  • tab_id tab-2: "Pricing" (https://example.com/pricing)
```

After the `Available tabs:` heading comes one line per tab, indented two spaces. Only the active tab, the one flagged `"active": true`, gets `(current)` at the end. If the `tabs` array is empty, Claude receives `No tabs available` instead.